**Does chaining tool calls in the Claude API require a special kind of thinking?**

No. Claude can make one tool call after another in either case, and what differs is where the thinking blocks land. A parser should be prepared for reasoning in the middle of a response: when server tools are involved, one response can carry thinking blocks between its calls. Client tools are covered by the same feature. The name for this placement of reasoning among tool calls is interleaved thinking.